Did the most recent batch of Claude API spans reach the observability endpoint? A success is labeled **Healthy** and a failure **Failing**, with the error visible on hover. An endpoint that has had no attempt yet is labeled **No data**, and one that gets no spans is labeled **Disabled**, with the reason on hover. The label may trail events by as much as a minute. All four appear in the **Delivery** column of the Console's OpenTelemetry settings page.